**Troubleshooting: Claude does not recall earlier turns (Claude API, Python)**

*Symptom.* A user tells your app "My name is Alice," then asks "What's my name?", and the reply from `claude-opus-5-6` shows no knowledge of the name.

*Likely cause.* Each request contains only the newest message. The Messages API holds no state between calls, so the full history must travel with every request. Using a message thread is the exception to that rule.

```python
# Sends only the latest turn
client.messages.create(
    model="claude-opus-5-6",
    max_tokens=16000,
    messages=[{"role": "user", "content": user_message}],
)
```

*Fix.* With the Anthropic Python SDK, keep one `messages` list for the conversation. Add the user turn before the call, send the whole list, and add the assistant turn afterward.

```python
messages.append({"role": "user", "content": user_message})
response = client.messages.create(
    model="claude-opus-5-6",
    max_tokens=16000,
    system="You are a helpful assistant.",
    messages=messages,
)
reply = next((b.text for b in response.content if b.type == "text"), "")
messages.append({"role": "assistant", "content": reply})
```

*Checks on the list you now send.*

- Look at `messages[0]`. Its role has to be `user`, so a history that opens with an assistant greeting breaks the rule.
- Two `user` entries in a row are not a defect. If someone typed twice before a reply came back, send both; the API merges adjacent messages of the same role into one turn.